**Where does the code-modernization pane get test results? Our runner writes no report file.**

The live progress pane in Claude Code's code-modernization plugin takes a module's test results from the reports that the module left: JUnit XML in the usual places, Visual Studio `.trx` files, or `.modernize/test-report.json`. A runner that leaves no report is still covered, because the pane then uses a test command that was run in the module's directory during the session. That applies to Maven, Gradle, pytest, Jest, dotnet, go, cargo, rspec, phpunit and more. In your case, the results come from running the tests inside the module's directory during the session.